**Q: I'm starting a Windows app on the Zoom Video SDK. Is there just one way to get participant video on screen?**

There are two, according to the Windows Video SDK concept page in the partner-built Zoom plugin for Claude, which lives in Anthropic's knowledge-work-plugins GitHub repository. The first is the Canvas API, also called SDK-rendered: you hand the SDK an HWND (a Windows window handle) and it draws the video there. The second is the Raw Data Pipe, or self-rendered path, where your own code receives YUV420 frames and displays them itself. The page says the choice affects quality, performance and capabilities. It sums up the Canvas API as "Best quality, zero effort" and the Raw Data Pipe as "Full control, more work."